Jess Yan, product manager for Claude Managed Agents, describes product management as a mix of craft and alignment. In her article "Product development in the agentic era," she says alignment work occupied her week for most of her career: meetings with cross-functional stakeholders and teammates, status reports, and ticket backlogs with her engineering team. With Claude, she says, she can pressure test ideas, automate workflows and get unstuck, and she now spends real time with users and her team on craft.